A recipe-discovery site tightened its agent's sandbox so that it could reach only a short list of hosts. Afterward the agent could no longer pull pages from cooking blogs that were missing from the list, although nobody had touched its search or page-fetching tools.

That behavior is by design in Claude Managed Agents (beta, header `anthropic-beta: managed-agents-2026-04-01`). When an environment uses `limited` networking, its `allowed_hosts` list also applies to the `web_search` and `web_fetch` tools. The blog hosts belong in `allowed_hosts` if the agent is meant to read them.

Other setups behave differently. An environment with `unrestricted` networking does not limit `web_search` or `web_fetch`, and neither does a self-hosted environment (`type: "self_hosted"`). There, any limit on the two tools comes from the agent toolset: `enabled: false`, or per-tool `allowed_domains` / `blocked_domains`.